**Q: How much faster do incidents get resolved with Artemis, according to Anthropic?**

Anthropic's case study on Artemis, the cybersecurity startup that built its platform on Claude, reports a 96% reduction in mean time to resolution, the average time it takes to close out a security incident. The case study describes this as eliminating multi-hour investigations. In their place, Artemis produces structured attack reports that cite their evidence, together with response options, in under five minutes. The 96% figure is also the headline of the case study, which is titled "How Artemis helps security teams cut incident resolution time by 96%."